**Q: I keep telemetry off in Claude Code, and a colleague is on Microsoft Foundry. Do we get to see long file writes as they happen, or only when they finish?**

Both of you can see them in progress since Claude Code 2.1.361 (January 6, 2027). On the Claude API, that release improved long tool calls to stream as they're written even where feature flags don't load, such as with telemetry off. On Microsoft Foundry, it made long file writes, edits and commands show progress as Claude writes them.

One environment variable turns off either behavior:

```bash
CLAUDE_CODE_ENABLE_FINE_GRAINED_TOOL_STREAMING=0 claude
```